While testing a new usage dashboard, Omar, a platform engineer, notices colleagues' email addresses attached to the incoming data. He never added them, and he'd like the shared dashboard to show totals without names.

This is expected behavior. When Claude Code is authenticated via OAuth, it includes `user.email` among its OpenTelemetry (OTel) attributes. The value is sent only to the OTel endpoint that the organization configures and never to Anthropic.

The place to handle it is the receiving side. An organization that doesn't want the address kept should work with its telemetry backend to filter out or redact the `user.email` field. Omar sets up that rule in his backend before opening the dashboard to the wider team.